**The example scan-plugins workflow**

`.github/workflows/scan-plugins.yml` is the example workflow in the README of the `scan-plugins` action from anthropics/claude-plugins-community. It triggers on `pull_request` for paths under `.claude-plugin/**`, runs on `ubuntu-latest`, and checks out with `actions/checkout@v4` and `fetch-depth: 0`. The job grants `contents: read` and `id-token: write`, and the second is needed only for the Workload Identity Federation (WIF) auth path.

```yaml
name: Scan Plugins
on:
  pull_request:
    paths:
      - '.claude-plugin/**'

jobs:
  scan:
    runs-on: ubuntu-latest
    permissions:
      contents: read
      id-token: write   # only needed for the WIF auth path
    steps:
      - uses: actions/checkout@v4
        with:
          fetch-depth: 0
```